**How to write reference answers with one clear key point**

An end-to-end test of retrieval augmented generation (RAG) pairs each question with a Correct Answer, and a judge model compares the system's Generated Answer against it. The Claude Cookbook RAG guide of July 2, 2024 recorded such a test, with Claude 3 Haiku generating, Claude 3.5 Sonnet judging, and references written for Claude 3-era models.

**Step 1: state the point that must appear.** One reference concerned examples in prompts. Its point was that examples reduce misinterpretation of instructions and make Claude's outputs more accurate. The generated answer included that benefit and was marked correct.

**Step 2: name the concrete action for a procedural question.** The reference on Claude for Sheets identified a specific starting move: make a copy of the pre-made workbook template that Anthropic provided. The judge looked for that action, found it, and passed the answer.

**Step 3: expect plausible substitutes to fail.** Claude 3.5 Sonnet marked an answer incorrect when it lacked the reference's key point, whatever merit its other claims had. Asked about an advantage of prompt engineering, Claude 3 Haiku cited resource efficiency and cost-effectiveness. The expected point was adapting a model through context in the prompt, so the answer failed even though the judge allowed that the cited benefits might be valid.